A product lead gives `/claude-api latency-optimize` fifty dollars to investigate a language-tutoring app's slow replies and steps away. She worries that the workflow might read her generosity as permission to make every Claude API conversation more expensive from now on.

The workflow treats these as two separate numbers. A budget for measuring covers the billed runs that time candidate changes, up to the amount named. A cost limit per task governs how much each completed task may cost. Naming the first doesn't set the second.

Unless the user names a per-task limit or says speed at any price, the limit is no extra cost. If she is willing to pay more per tutoring task for shorter waits, for example through a paid lever such as fast mode, she states that limit in her request alongside the measuring budget.